**`run_tools` in the Vertex AI course's tool-use code**

`run_tools` is a Python function in the Claude Academy course on Claude with Google Cloud's Vertex AI. It collects the `"tool_use"` blocks in a message from Claude, which are the blocks that request a tool call, and calls `run_tool` for each one. The singular `run_tool` is the dispatcher that executes one tool by name:

```python
def run_tool(tool_name, tool_input):
    if tool_name == "get_current_datetime":
        return get_current_datetime(**tool_input)
    elif tool_name == "add_duration_to_datetime":
        return add_duration_to_datetime(**tool_input)
    elif tool_name == "set_reminder":
        return set_reminder(**tool_input)
```